**Q: I assumed that Code tab scheduled tasks give me two hours to approve a prompt, like the Claude tab does. Mine stopped in under an hour. Why?**

The two-hour wait applies only to the Claude tab. In a scheduled run in the Code tab of Claude Desktop on third-party (3P), an approval prompt that goes unanswered for about 48 minutes is denied, and the run stops.

One kind of prompt behaves differently in Code. If the prompt is for a connector tool that you set to always need approval, Claude Desktop denies it after 45 minutes instead, and the run goes on without that step rather than stopping.